Each of Claude Platform's four approaches to tool context has its own target:

- Tool search reduces the tool definitions loaded upfront.
- Programmatic tool calling reduces `tool_result` roundtrips, the back-and-forth exchanges of tool calls and their outputs.
- Prompt caching reduces the token cost of tool definitions that repeat across requests.
- Context editing reduces the old `tool_result` blocks kept in conversation history.

A `tool_result` block is the content that returns a tool's output to Claude.